# Network access in Claude Code cloud environments

A Claude Code cloud session runs in a cloud environment, and each environment has exactly one *network access level*. The level governs the outbound connections that the environment's sessions can make. A newly created environment begins at **Limited** with the **Allow package managers** checkbox selected, which lets its sessions reach package registries and other domains on the allowlist. Organizations with the unified HIPAA configuration applied have separate network access guidance and should read it first.

## Changing the level

Open the environment for editing and use the **Network access** selector in the dialog. A shared environment, which an Owner on a Team or Enterprise plan makes available to the whole organization, opens read-only in that dialog. An Owner edits its network access on the **Cloud environments** page in admin settings.

## When a change takes effect

After the network access of an Anthropic-hosted environment changes, sessions that already exist adopt the new setting in about a minute. That timing covers requests that commands such as `curl` send through the agent proxy. A request that stays blocked beyond that point calls for a new session.

Some traffic skips the agent proxy: requests to certain package registries, npm and PyPI among them, and to certain content delivery networks (CDNs). Removing access to one of those hosts therefore may not cut off a session that already exists.

## MCP connectors in your own environments

In environments that belong to you, an enabled MCP connector needs no entry in the **Allowed domains** field, since its traffic goes through Anthropic's servers. To narrow the set of tools Claude can reach, turn off each connector that you don't need.